Each call to a custom tool (a tool implemented in your code) has a permission outcome, and a self-hosted sandbox worker in Claude Managed Agents (beta) should act on it. With a hand-written worker, adding that handling is your job. The prebuilt option that does it for you, in the SDK versions listed as supporting the behavior, is the SDK worker.